**What exactly does `webhooks().verify()` check?**

*Reviewing a colleague's Rust receiver for Claude Managed Agents webhooks. It makes one `verify` call. Is that only a signature check, or more?*

It checks two things about the incoming delivery: its signature and its timestamp. You don't need a separate step for either one. The call takes two inputs, the raw request body and the request headers:

```rust
let event = client.beta().webhooks().verify(&body, &headers)?;
```

While reviewing, confirm that `body` is the raw body of the HTTP request. Managed Agents is in beta, which is why the method sits under `client.beta()` in the Rust SDK. Among the cloud platforms' clients, only `platforms::aws` and `platforms::google_cloud` have the Managed Agents methods.